**The profile exists, yet unlinking it returns "not found"**

Suppose a customer's user profile is known to exist, but the call to end its connections comes back `404`. In Linked billing, part of the Claude Platform OAuth beta, the other cause of that code is a request without this header:

```
anthropic-beta: user-profiles-search-2026-08-30
```

That is how the unlink endpoint, `POST /v1/user_profiles/{id}/unlink`, behaves. A status check with `GET /v1/user_profiles/{id}` gives `400` when its beta header is left off. On unlink, `400` points to `oauth_app_id`: the field was omitted, or its value doesn't have the form of a client ID.